**Intralinks DealCentre AI on the Claude Marketplace**

Intralinks DealCentre AI is a listing on the Claude marketplace, at claude.com/marketplace/plugins/intralinks-dealcentre-ai. It is an MCP (Model Context Protocol) server, meaning a program that exposes a set of tools Claude can call. This server connects Claude directly to a user's deals and gives AI-powered access to DealCentre AI data rooms for mergers and acquisitions (M&A) due diligence.

The platform behind the server is DealCentre AI itself. Its listing describes it as Intralinks' AI-enabled dealmaking platform, used for M&A due diligence, divestitures and other secure financial transactions. A data room, in this setting, is the organized collection of a deal's documents, and due diligence is the examination of those documents by the parties to the transaction.

At the most basic level the server handles navigation. Through it, Claude can list a user's deal records and inspect them, and it can browse or search the folder structure of a data room.

The server offers ten tools in total:

- `ask_deal_ai`
- `create_document_request`
- `get_all_deals`
- `get_data_room_index`
- `get_deal`
- `get_deal_activity`
- `get_deal_contents`
- `get_document_insights`
- `search_deal_contents`
- `submit_question`

The listing states the purpose of the whole set in terms of where the work happens. Taken together, it says, the tools let dealmakers "query, monitor, and drive an active M&A data room from within Claude, rather than switching to the DealCentre web app."